Claude Mythos 5.2, Claude Mythos 5.1 and Claude Mythos 5 are limited availability models. Only organizations verified through Anthropic's verification programs can use them, and the Cyber Verification Program is one such program. To request access, an organization applies to the program that covers its use case.